**Q: How has engineering work at Doppel changed since it built its Claude-based detection loop? Has anyone in leadership described it?**

Natasha Mohanty, SVP of Engineering at Doppel, described it in Anthropic's case study on the company, which builds defenses against phishing and social engineering. Speaking of Doppel's engineers, she said: "Instead of patching one miss at a time, they're building the systems that patch themselves." A miss here is an email that Doppel's detection got wrong. The case study reports that the engineers now spend less time firefighting and more time on new products.